Playbook positions, review framework, house style and supervision model are examples of questions that each claude-for-legal plugin keeps to itself. Practice setting, company name, industry, what the company sells, size, jurisdictions, regulators, risk appetite and escalation names belong instead in a company profile that the plugins share, and they should not be re-asked once that profile exists. This division is laid out in the cold-start-interview skill of Anthropic's legal-clinic plugin.